**I was told tracing is completely unavailable to HIPAA organizations on the Claude API. True?**

Not entirely. OpenTelemetry export for `/v1/messages` is not HIPAA eligible, but HIPAA organizations can export metadata.

Zero data retention (ZDR) works differently. The export is marked eligible under Legacy ZDR and Enterprise Frontier Safeguards (EFS ZDR, in beta), and each span has the same ZDR eligibility as the feature that produces it.

Whatever your arrangement, Anthropic's terms don't govern the destination. After delivery, the data is held outside Anthropic by the service you chose, under that service's retention and access controls. Spans produced by the SDK travel directly from your environment to your exporter.